A per-session secret is what each sandbox receives on Daytona, Modal and Vercel in the claude-quickstarts self-hosted sandboxes examples for Claude Managed Agents. On those three providers the sandbox no longer holds the environment key, the credential minted in the Console for the self-hosted environment. Any work item that arrives without a per-session secret is refused.